`ant apply`, a command of the Anthropic CLI (`ant`), operates on files that describe Claude Platform resources. Each kind of resource has its own file layout, and the command infers which kind a given file represents. Files can refer to one another by path. The command also uses a file named `claude-lock.json`, and a setup for running it in CI (continuous integration) is documented.